**Checklist: adding an organization or a Claude product when an existing organization has ZDR**

Use this list when one of your organizations already has zero data retention (ZDR, here the Legacy ZDR arrangement) and your use of Claude is about to grow. Under ZDR, prompts and responses are not stored at rest after the API response returns, except where needed to comply with law or combat misuse. The arrangement does not automatically follow you everywhere.

1. **Creating a new organization?** Do not assume that it has ZDR. Enablement happens one organization at a time, and sharing an account with a ZDR organization does not extend it. Your Anthropic account team has to enable ZDR separately for the new organization.

2. **Making a ZDR request on the first-party Claude API?** Send it to the Anthropic sales team at claude.com/contact-sales.

3. **Starting on Claude Platform on AWS?** Its data retention policy matches that of the first-party Claude API. ZDR there is available on request, and the person to contact is your Anthropic account representative.

4. **Turning on metrics logging in Claude Code?** Note the exemption first. With metrics logging enabled, productivity data such as usage statistics falls outside ZDR and may be retained.

5. **Rolling out Claude for Excel?** List it as outside ZDR, because Claude for Excel is not currently eligible.

One caveat applies even where ZDR is in place. Anthropic may retain data where the law requires it or where its automated trust and safety systems flag it, and the inputs and outputs of a flagged chat or session may be kept for up to 2 years.